# Drawings as snapshots in Claude Code mods

Each place where a Claude Code mod can draw, such as a pane, the band above the prompt, or the spinner, is called a render site. Before drawing a site, Claude Code fires the `ui.render` event, and the mod's hook returns the content. What appears on screen is a snapshot of that return value. It stays unchanged until the hook runs another time, so the question for any update is who causes the next run.

**Runs that Claude Code starts itself.** The hook runs again when the site's props change and when the terminal's width changes. A third case covers failure: if a `Client` in the site fails and the mod handles the `ui.fault` event, Claude Code waits for the `ui.fault` hooks to return and then runs `ui.render` one more time. That extra run lets the hook leave the failed `Client` out of its drawing.

**Runs that never happen unprompted.** Claude Code has no built-in timer for the hook, and it can't detect that a variable in the mod's module now holds something else.

**Runs that the mod requests.** After changing its own data, the mod calls `$.ui.invalidate('ui.render')`. In this JavaScript button, `count` is a module-level variable that the same hook displays:

```javascript
Button({
  key: 'more',
  label: 'Add one',
  onPress: () => {
    count += 1
    $.ui.invalidate('ui.render')
  },
})
```

Without the second line of the callback, the number would rise in memory while the pane went on showing the old one.

**Runs triggered by a write.** Values kept in `$.state`, the mod's reactive state for a session, are the exception to the manual call. Writing such a value redraws the sites that read it, so no `$.ui.invalidate` is needed.